**Decision guide: same framing or a cinematic progression?**

When Claude uses the QuickDesign skill (from the anthropics/claude-plugins-community repository) to plan a video of several Seedance R2V segments, it has to decide whether each segment opens on the same framing. R2V means reference-to-video, and framing means the camera's angle and distance in a segment's first frame.

**Did the user say nothing about angles?** Keep the framing identical. For documentary or casual UGC (user-generated content), the skill's default is that all segments share one framing, such as "Medium shot framing chest-up, eye-level" for segments 1, 2 and 3. Cardinal rule #10 in the skill's SKILL.md says not to change camera angle or distance between segments unless the user explicitly asks. The reasoning is that a street interview, a kitchen demo or a founder POV reads as a single camera point, where the cut is carried by the gesture or the spoken line.

**Did the user explicitly opt in?** Requests such as "cinematic angle changes", "alternate angles each segment" or "cut to close-up at the punchline" qualify. A framing progression is then appropriate, for instance a wide medium shot, followed by a medium close-up, followed by a close-up of the face. The skill says not to apply such a progression silently.

**Why does the choice matter?** The skill's reference file `first-frame-not-camera-motion.md` explains that at each cut the viewer's eye snaps to wherever the next segment's frame 1 lands, so the opening frame becomes the new shot. A meaningful change there, such as medium to close-up, makes the cut read as cinematography. The 4-15 seconds of micro-movement within a segment is decoration and does not define the cut.